**Q: We don't have a DPA template to hand over during setup of the claude-for-legal privacy plugin. What happens then?**

The privacy-legal plugin's cold-start-interview skill tells Claude to flag that as a gap after it writes your practice profile. The same applies if you couldn't produce a reference privacy impact assessment (PIA). A data processing agreement (DPA) template and a reference PIA are two of the three seed documents that the interview reads, alongside your privacy policy. For a missing standard DPA, the skill supplies both a warning and an offer: "You're running without a standard DPA — first time a customer asks, you'll be negotiating from scratch. Want to draft one?"